**Q: How much contact management can I do through Claude with the BoldTrail plugin? I'd like to look people up, fix records and clear out dead entries.**

The first two are covered, and the third is not. With the BoldTrail plugin, Claude can find contacts by name, status, tag or owning agent, then open a contact's full profile and timeline. It can add new contacts, update contact details and add notes. Deleting contacts is not available through the plugin, so you cannot remove dead entries this way. Lookups are limited to the contacts associated with your BoldTrail account and role, and each change is performed as you, the signed-in user.